A property-management firm wants to show its leadership Claude entering tenant records into a desktop application by Friday. The developer has begun writing a container, click handlers, and a small viewer page from scratch, and the list keeps growing.

A complete working example already exists. The computer use reference implementation lives in `computer-use-demo` in the `anthropics/claude-quickstarts` GitHub repository, at https://github.com/anthropics/claude-quickstarts/tree/main/computer-use-demo. It demonstrates Claude's computer use tool, which provides screenshots plus mouse and keyboard control of a desktop, and it includes four things:

- A containerized environment suitable for computer use, defined in a Dockerfile.
- Implementations of the computer use tools, under `computer_use_demo/tools`.
- An agent loop, `computer_use_demo/loop.py`, which calls the Claude API and runs the tools.
- A web interface for the container, loop, and tools.

To run it with `computer_toolset_20260801`, the developer picks a supporting model and selects the toolset under **Tool Versions** in the sidebar.